The reference flow in the Zoom plugin's Unreal Architecture page traces the path that calls take in a Zoom Meeting SDK integration built in Unreal. A call begins in Unreal Gameplay/UI and passes to the Unreal Wrapper, the layer that adapts methods for Blueprint/C++. From the wrapper it goes to the Meeting SDK Core, and from the core it reaches Zoom services. The Zoom plugin is a partner-built Claude plugin for planning, building and debugging Zoom integrations, kept in the anthropics/knowledge-work-plugins GitHub repository.